**Briefing: What Task 3 of the initiating-coverage Skill Delivers**

*Subject.* The valuation step of the initiating-coverage skill, found in the equity-research plugin of anthropics/financial-services, produces one new document and extends one existing workbook.

*Written analysis.* The document runs 4-6 pages and is named:

```
[Company]_Valuation_Analysis_[Date].md
```

It opens with an executive summary that carries the price target. One page each goes to the discounted cash flow (DCF) analysis with its sensitivity table, the comparable companies analysis with its statistical summary, the investment recommendation, and the key catalysts and risks. Half a page covers precedent transactions, if applicable. Another half page holds the valuation summary and the football field, a chart of each method's low-to-high range.

*Workbook.* Claude is told not to create a separate Excel file. It adds tabs to the financial model from Task 2, which keeps all quantitative data in one place:

```
[Company]_Financial_Model_[Date].xlsx
```

The added tabs are DCF, sensitivity analysis, comps, precedent transactions (if applicable) and valuation summary.

*Standard for success.* Among the criteria are a defensible price target, a clear buy/hold/sell recommendation, 3-5 key catalysts and 3-5 key risks. The analysis must also be auditable and transparent.

*Downstream use.* Task 4 (Charts) draws on the valuation for DCF sensitivity heatmaps, the football field and scenario comparison charts. Task 5 (Report Assembly) integrates it into the final report, where the price target and recommendation form the foundation of the final investment recommendation.